Destroying an `anthropic_beta_claude_tag_slack_workspace` resource with the Anthropic Terraform provider removes it from the Terraform state but does not change the Slack workspace in the API. To clear the workspace's settings, apply `settings = {}` first and remove the resource afterwards.

```terraform
resource "anthropic_beta_claude_tag_slack_workspace" "example_beta_claude_tag_slack_workspace" {
  id = "slws_01Hq8TzW5mKc2YbX7vNd4RfJ"
  settings = {}
}
```